**Q: I keep getting bland, samey layouts out of AI tools. What does Subframe claim to do differently, and what is it actually built on?**

Subframe, a design plugin in the Claude marketplace, is a visual design tool built on HTML and CSS. Its listing addresses your complaint directly: it says you can design or redesign mobile and desktop app screens and websites "that reflect your taste, not generic AI slop." That phrase is the listing's own description of the product. The listing also says that Subframe learns your preferences and that a design starts with inspiration from real apps and landing pages.